Fast mode in Claude Code is one of the things the prompt cache is keyed on. The prompt cache stores the already processed start of a request so it need not be computed again, and enabling fast mode partway through a conversation forces that history to be prefilled anew, at fast mode prices. Lydia Hallie's article "Maximizing the value of your Claude Code sessions," dated August 14, 2026, therefore advises that anyone who plans to use fast mode enable it at the start. Switching it off again is free as far as the cache goes.